**Triage: how much of an existing Claude app eval to keep**

A Claude application sometimes arrives with an eval attached: a set of cases, a runner that feeds them to the app, and a grader that scores the results. How much survives depends on two judgments, an audit and the owner's trust.

The audit comes first. Read the cases themselves, examine the cases, the runner and the grader, and report what turned up. Only then decide on reuse. The audit does not answer whether the inputs still represent real traffic. That question goes directly to the app's owner.

Three outcomes follow.

**Trusted by both.** The audit raises no objection and the owner believes in the eval. It becomes the starting point, and its grading is reused.

**Partly trusted.** The typical verdict is "the inputs are fine but the grading is vibes." Keep the inputs and rebuild the grading.

**Not trusted.** The old cases are treated as one source of inputs among several, next to logs, tickets and fresh examples.

For the parts that are kept, reuse means leaving them intact. A grader that already exists is wrapped so that the eval can call it; its logic is not rewritten. A harness that already runs the app is not replaced. It gains a thin adapter whose job is to write two outputs:

```
results.jsonl
traces/
```

The eval report in the `/claude-api build-eval` workflow depends on this shape and on nothing else, so a team's own script can feed the report once the adapter is in place.

In all three outcomes, still ask the owner where realistic inputs could come from.